**Q: Is there a worked example of a Claude assistant that always acts through tools? What does the setup involve?**

The Claude Cookbook has an SMS assistant built with the Anthropic Python SDK. It gives Claude two tools: `send_text_to_user`, which sends a text message to a user, and `get_customer_info`, which looks up customer data by username. Setting `tool_choice` to `any` obliges Claude to call one of them, so it either sends a text or fetches more customer information:

```python
response = client.messages.create(
    system=system_prompt,
    model="claude-haiku-5-5",
    max_tokens=4096,
    tools=tools,
    tool_choice={"type": "any"},
    messages=messages,
)
```

Here `tools` holds the two definitions, and `system_prompt` tells Claude not to call `get_customer_info` until the user has provided a username. The example runs on Claude Haiku 5.5 because Claude Opus 5.5, Claude Sonnet 5.5 and Claude Fable 5.1 reject `any` with a 400 error.